Versine is a plugin listed on the Claude marketplace. It brings peer-to-peer money handling into a conversation with Claude, so a user can send money to a friend, request money from one, or split an amount among several. The Versine listing states that every payment is approved by the user in the Versine app, which means the final step of paying happens in that app and not in the chat.